**Q: Claude just answered something in our Slack group DM and nobody tagged it. I thought it only saw messages with an @-mention?**

That isn't how Claude Tag works in a group DM, a Slack direct message among several people. Claude reads the top-level messages there, including those that don't mention it. There are three cases:

- **A top-level message that mentions `@Claude`:** Claude replies in a thread under that message.
- **A reply in a thread that started with an `@Claude` mention:** the reply reaches Claude without another mention.
- **A top-level message with no mention:** Claude decides whether to reply.

You most likely saw the third case or the second. If you want fewer unprompted replies, you can ask Claude to reply in that group DM only when someone mentions it.